**I'm building my first agent on Claude Managed Agents. Can I just paste my service's API key into the system prompt so the agent has it?**

No. In Claude Managed Agents (beta, header `managed-agents-2026-04-01`), every secret belongs in a vault, the platform's store for credentials. Keep keys out of system prompts, out of agent definitions, and out of messages.

Once the secret is stored, attach the vault by passing its ID in `vault_ids` when you create the session or the deployment. The field name varies by SDK: it is `vaultIds` in Java, `vaultIDs` in PHP, `VaultIds` in C#, and `VaultIDs` in Go.